**Q: I opened one of the Anthropic TypeScript SDK's ecosystem test projects to edit it in place, and the import from `./shared/cases` points at a folder that isn't there. What am I missing?**

During a test run, the runner copies the `shared/` directory into each project's temp copy as `./shared/`. Inside project directories that folder is git-ignored, so it is not checked in there. To work on a project in place, copy or symlink `shared/` into the project directory yourself.

The import from `./shared/cases` is the correct way for a project to get the SDK calls that all projects run. The project should also add its `shared` directory to the tsconfig `include`, so that `shared/type-tests.ts`, which holds the `@ts-expect-error` checks, is checked too.